A clinic scheduling app on Claude Opus 5 sometimes returns booking JSON without the optional notes field, contrary to what the developer read about field order.

In Structured outputs schema rules, the order of properties in "Property ordering" and the "Schema compilation" material describe only models later than Claude 5.5. The exception is the 429 error, which applies to all models, so the app should handle it.

Structured outputs, which constrain responses to a JSON schema, work differently on Claude Opus 5, Claude Mythos Preview and other models numbered 5.5 or lower. These models write properties in the order the schema lists them. They can skip an optional property and can't return to it after writing a later one. Listing `notes` after the required properties, or making it required with `null` allowed, addresses the loss. Schemas on these models compile into grammars cached for 24 hours from last use.